# How to return to the old release on Docker Compose after adding an encryption key

These steps apply to self-hosted Claude Managed Agents on Docker Compose when you added an encryption key during an upgrade, you're now rolling back, and the log says `no encryption key is configured`. There are two Compose directories, the folders that hold `docker-compose.yml`: an old one and a new one.

1. Find the `CMA_STORE__CREDENTIALS_ENCRYPTION_KEY` line in the new `.env` and copy it into the old `.env`.
2. From the old directory, run `docker compose down`.
3. Move to the new directory, start its server, and encrypt whatever secrets are still unencrypted. This step matters because a server that has a key can't use unencrypted secrets.

   ```bash
   docker compose up --build -d cma-server
   docker compose exec cma-server sh -ec '
     case "$(uname -m)" in x86_64) plat=linux_amd64 ;; aarch64) plat=linux_arm64 ;; esac
     exec "/opt/cma-server/bin/$plat/cma-server" reseal -config /etc/cma-server/config.yaml'
   ```

   The `case` line picks the binary for the machine: `linux_amd64` on x86_64 and `linux_arm64` on aarch64.
4. Redeploy the old release.

## Sessions afterward

If the old release is 0.16.x or earlier, it can't always continue a session that the new release served. Start a new session for the work, and use the failing session's error to decide whether it's worth keeping.

- With `model_request_failed_error` on every turn, the session can continue after your next upgrade. The text is `The block is bound to a different conversation` on the Claude API and `the model request failed with status 400` on other providers.
- With `unknown_error`, the session has ended and can't continue.